Before he sketches the architecture of a study assistant for a history course, Tomasz wants to know whether getting answers with references to the readings will force him onto one special model. He would rather not maintain a second model just for that.

He does not need to. The citations feature of the Claude API, which lets Claude point to the passages of supplied documents that back its answer, is supported on all current Claude models. Anthropic's citations documentation holds the list of those models. The Claude Cookbook's Citations notebook uses `claude-sonnet-5-5`, and its Python setup is a ready starting point:

```python
import os
import anthropic

ANTHROPIC_API_KEY = os.environ.get("ANTHROPIC_API_KEY")
client = anthropic.Anthropic(api_key=ANTHROPIC_API_KEY)
MODEL = "claude-sonnet-5-5"
```

Tomasz passes `MODEL` to `client.messages.create` and turns the feature on for each reading by adding `"citations": {"enabled": True}` to its document block.